**Q: We have machines where someone leaves Claude Desktop as the front window and walks away for hours. Downloaded updates seem to sit there. Can I make them install earlier?**

Yes, use the `autoUpdaterIdleRestartHours` key. It lets an update install sooner on an idle device where a Claude window stays in front, which is the situation you describe.

Set it to a number of hours below the enforcement window. That window is the time after a download at the end of which Claude Desktop restarts itself to install an update that is still pending. It lasts 72 hours by default, and `autoUpdaterEnforcementHours` can shorten it. If you have shortened the window to 24 hours, for example, give `autoUpdaterIdleRestartHours` a value under 24.